`/call-summary` is a command in the Sales plugin for Claude, which is listed in the Claude marketplace. It takes call notes or call transcripts as input and processes them into structured summaries. Each summary comes with action items and draft follow-ups. Like the plugin's other commands, it works standalone with web search and the user's input.

```
/call-summary
```